Some processes have no way to take a credential through an in-memory channel. For those processes, Claude Desktop on third-party (3P) puts the credential in a file that exists only briefly. Permissions on each such file are owner-only from the moment it is created, and cleanup is automatic, so nobody has to delete it by hand. Files of this kind are called transient credential files.